**Text for some clients, rejection for others: two MCP examples**

A client with no UI extension calls a UI-enhanced tool on a Model Context Protocol (MCP) server, and it should get meaningful text content in return. A different client connects to a server that insists on a particular authentication extension the client lacks, and the server is free to turn that connection away. Both outcomes are valid under graceful degradation, MCP's handling of one-sided extension support. Extension authors are advised, as good practice, to write down the expected fallback behavior.